**Troubleshooting: `cache_read_input_tokens` dropped to zero**

**Symptom.** An application that uses prompt caching on the Claude API becomes slower and more expensive, and its responses show `usage.cache_read_input_tokens` at zero. Unless cache diagnostics is in use, this zero is the sole sign of the miss, and it carries no hint of what was different about the request.

**Background.** The savings from prompt caching depend on the opening portion of the prompt being byte-for-byte identical to that of a recent request. Changes that look harmless can invalidate the cache without any notice.

**Changes known to cause this:**

- A tool moved to a different position in the tool list.
- The system prompt has a timestamp interpolated into it.
- An earlier message in the conversation was edited.

**Diagnosis.** Checking each suspect by hand is guesswork, and cache diagnostics replaces it. Include a `diagnostics` object in your requests and set its `previous_message_id` to the `id` of the prior response, which must have come from a request that also included the object. The API compares the two consecutive requests and tells you whether the model, the system prompt, the tools, or the message history is where the prefix diverged. Then correct the code that produces that component.

**Interpreting the result.** The comparison examines how the two requests are structured. It runs independently of whether the cache hit, so the response's `diagnostics` value is not a hit-or-miss indicator. Read two fields together: `usage.cache_read_input_tokens` shows how many input tokens were read from the cache, and `diagnostics` shows whether and where the request differed from its predecessor. A result with no divergence does not on its own confirm that a cache read took place.